A newly appointed program manager at a biopharma company is under pressure to show AI results in the first few weeks. He is unsure what the opening month should contain.

In the 90-day pilot roadmap of Anthropic's Enterprise AI Transformation Guide for Life Sciences, Days 1–30 ("Start and scaffold") go to groundwork. The guide says: "None of it produces output yet, but all of it determines whether the next sixty days hold up."

Two of the month's tasks set leadership and scope. He convenes the steering committee, confirming the executive sponsor, agreeing on decision rights and setting a meeting cadence that keeps pace with the speed of execution. He also picks one or two pilots from lower-risk, high-value use cases, such as scientific documentation or literature review, and defines exactly which workflow each pilot lives in.